A support lead, Omar, notices that one saved note used by his team's agent gives last year's opening hours. He asks a developer how to read that single note, correct it, or remove it.

The Claude API beta reference calls the note a memory, and it sits inside a memory store. Addressing it takes two identifiers, `memory_store_id` for the store and `memory_id` for the memory:

```
GET    /anthropic/v1/memory_stores/{memory_store_id}/memories/{memory_id}
POST   /anthropic/v1/memory_stores/{memory_store_id}/memories/{memory_id}
DELETE /anthropic/v1/memory_stores/{memory_store_id}/memories/{memory_id}
```

All three requests share one path, so the method selects the action. GET is Retrieve a Memory, POST is Update a Memory, and DELETE is Delete a Memory. To correct the hours, the developer sends POST to the path that includes `memory_id`; the shorter path ending in `/memories` creates a memory when it receives a POST.